Before approving anything, a cautious agency account lead likes to read exactly what an app is asking to do. While linking a design service to claude.ai, he pauses at the permission prompt and wants to know what it should say.

When QuickDesign is added to claude.ai as a custom connector through its MCP server, the OAuth consent screen opens at `my.quickdesign.io/mcp/authorize`. According to the quickdesign skill's MCP reference, it lists the requested scopes as:

"Search Spy Brands library, view ads, look up models / costs, list your designs"

Spy Brands is QuickDesign's competitor ad library. Below the scopes, the screen asks the user to Allow or Deny. If the account lead chooses Allow, claude.ai gets a token in the background and the connector turns green, making the `quickdesign_*` tools available in new chats.